Claude for small business connects to Intuit QuickBooks, HubSpot, Shopify, Stripe, Gusto, Canva and 25 more tools. A connection is not required for a workflow to run. When an owner's tool isn't linked, every workflow still works from a spreadsheet, a PDF or a forwarded email. Anthropic says the workflows get better as the owner connects more tools.